**`agent.tool_use`, `agent.mcp_tool_use` and `agent.custom_tool_use` when paused**

Any of the events `agent.tool_use`, `agent.mcp_tool_use` and `agent.custom_tool_use` can represent a paused tool call in Claude Managed Agents (beta, `managed-agents-2026-04-01`). The marker is this field on the event:

```json
"evaluated_permission": "ask"
```

A call so marked waits until the client answers it. Two permission policies lead there: `always_ask`, and `auto` when there is no determination for the call. The answer is a `user.tool_confirmation` event whose `result` is `allow` or `deny`.